**Q: One entry in our Claude Tag Bundle has some expression text under `match.condition`, while the rest show `null`. Can I clear it through the API and then edit the entry?**

You can't. `match.condition` holds an extra condition on the request, written in Common Expression Language (CEL), and it's `null` when an entry has none. The Claude Tag API can't set this field, and having a condition makes the whole domain entry read-only.

That entry therefore has `read_only` set to `true`. The API will still return it to you, condition included, but any update or delete fails with `400` and the error code `domain_read_only`. Clearing the condition would itself be an update, so it's refused too. The Claude Tag API is a beta limited to Claude Enterprise organizations.